Turning a regular Claude API request into a streamed one in C# does not call for a new parameter type. The `MessageCreateParams` object built for `Messages.Create` works as is. The single awaited call is replaced with an `await foreach` loop that receives chunks as they come in, and the method it iterates over in the Anthropic C# SDK is `Messages.CreateStreaming`. Here `client` is an `AnthropicClient`.

```csharp
await foreach (var message in client.Messages.CreateStreaming(parameters))
{
    Console.WriteLine(message);
}
```